**Where the Claude apps gateway keeps device grants and rate-limit counters**

Device grants and rate-limit counters for a Claude apps gateway live in PostgreSQL, so every deployment has to tell the gateway which database to use. The address is a single-host URL beginning with `postgres://` or `postgresql://`. Listing several hosts separated by commas doesn't work. That URL goes in the `postgres_url` field, which sits in the required `store` block of the gateway's configuration file, `gateway.yaml`. All other `store` fields are optional, which makes `postgres_url` the one value the block can't omit.